**Q: How does the reg-gap-analysis skill in Anthropic's claude-for-legal repository describe how much work a fix will take? I'd like to know what labels to expect.**

This skill in the AI Governance plugin has an "Effort to close" field for each requirement it compares against current practice in Step 3. The field names the kind of work involved, chosen from six options:

```markdown
**Effort to close:** [Policy update only | Process change | Product/system change |
New assessment required | Vendor renegotiation | Registration / filing]
```

A gap may therefore need only a policy edit, a changed process, a change to the product or system, a fresh assessment, a renegotiation with a vendor, or a registration or filing. The field sits just before the entry on the risk of non-compliance.